**Two steps to expose an MCP server's tools after a chat has begun**

Editing `tools` on a Claude Messages API request invalidates the prompt cache for the whole conversation, so a beta route avoids that edit for MCP connector servers. First, enter the server's connection details in `mcp_servers`, as for any connector request. Second, append a `role: "system"` message holding a `tool_addition` block, with an `mcp_toolset` as its definition. Send `inline-tools-2026-09-15` with a single `mcp-client` header, either `mcp-client-2026-09-15` or `mcp-client-2026-11-21`. Using the connector this way leaves its data retention terms in force.

```json
{"role": "system", "content": [{"type": "tool_addition", "tool": {"type": "tool_definition", "definition": {"type": "mcp_toolset", "mcp_server_name": "calendar"}}}]}
```